**In-flight requests and late results (async tools, Claude Messages API)**

An in-flight request is one that the application has sent and whose response hasn't returned yet. A late result, the follow-up `tool_result` for a call first answered with `status: "running"`, can become ready during that window. The application holds the result until the response comes back and then includes it in the message that follows that response. This timing fits the requirement that a response from Claude sit between two results for the same call.